MCPB, the format that bundles a local MCP server with its runtime, is ranked as the secondary distribution path for MCP servers by the build-mcpb skill in Anthropic's mcp-server-dev plugin. The skill states that Anthropic recommends remote MCP servers for directory listing, and it links to https://claude.com/docs/connectors/building/what-to-build for that guidance.